Batch action is the term for several computer use `tool_use` blocks arriving together in one Claude API response. With `computer_toolset_20260801`, Claude can plan a short run of steps, for example a click, then typing, then a screenshot, and return all of them at once. The response is shaped just like parallel tool use. The difference lies in execution: the application must run the blocks one after another in order, not concurrently.